**Q: My eval came back with a bad score. Doesn't that prove the Claude model I picked is too weak for the job?**

It proves less than that. A low eval score shows that the model got too many test cases wrong, but the number can't tell you whether the model or your prompt is to blame. A score counts failures without explaining them. To find out which one is at fault, read the failed cases themselves, as Claude Academy's Introduction to Evals course recommends.

The course's August 2026 demo shows the difference. Claude Haiku 4.5 failed 8 of 50 report-extraction cases, and reading them revealed that five traced to a prompt that never said when `null` was the right answer. Newer models will give different results.